**Running a whole-plugin output comparison in Claude Code**

Before a plugin goes to the Claude plugin directory, its developer should see how the output differs when the plugin is present and when it is absent. The directory's validation and scan don't answer that question, because they look at how the plugin is built. When the goal is to run this comparison across the entire plugin rather than one skill at a time, the Claude Code command for it is `claude plugin eval`.